### Plain text output as a status line fix

Plain text output is the suggested remedy when a Claude Code status line, the script-driven bar at the bottom of the interface, shows corrupted text. Simplifying the script means dropping complex escape sequences such as ANSI colors and OSC 8 links, which can garble the display when they overlap with other UI updates. This Bash script reads the session JSON from stdin and prints only the model name:

```bash
#!/usr/bin/env bash
input=$(cat)
model=$(echo "$input" | grep -o '"display_name":"[^"]*"' | cut -d'"' -f4)
echo "[$model]"
```